When a Claude Code plugin needs only one Model Context Protocol (MCP) call, such as creating an item with `mcp__plugin_api_server__create_item`, the call can be surrounded by checks. Required fields from the user are validated beforehand, the tool receives that validated data, and afterward come an error check and a confirmation. The plugin-dev tool-usage reference calls this four-step arrangement the simple tool call pattern.

```markdown
Steps:
1. Validate user provided required fields
2. Call mcp__plugin_api_server__create_item with validated data
3. Check for errors
4. Display confirmation
```